`MCPServer`, imported from `mcp.server`, is the Python class behind the sample server in the Claude Platform MCP tunnels quickstart (research preview). The script names the server `hello-server`, registers one tool called `hello` with the `@mcp.tool()` decorator, and runs over the `streamable-http` transport on port 9000 with stateless HTTP enabled.

```python
from mcp.server import MCPServer

mcp = MCPServer("hello-server")


@mcp.tool()
def hello(name: str = "world") -> str:
    """Say hello to someone."""
    return f"Hello, {name}!"


if __name__ == "__main__":
    mcp.run(transport="streamable-http", host="0.0.0.0", port=9000, stateless_http=True)
```